# How to find token usage in Claude traces

Token usage in OpenTelemetry traces from the Claude API and the Anthropic SDK isn't always on the span that names the operation. Identify the span first, then read the usage from the right place.

**1. For the Messages tool runner, read the request children.** The SDK emits an `INTERNAL` span named `anthropic.messages.tool_runner` for the runner's loop. It attaches to whichever span is current in your application when the loop starts, or has no parent if none is current. Two kinds of children appear below it: an `anthropic.messages.create` span for each request in the loop, and a tool span for each tool use that the runner runs. The runner span has no usage attributes, so take the loop's usage from the `anthropic.messages.create` children.

**2. For compaction, read the model requests.** An `anthropic.compaction` span marks the API compacting the context. It has an `anthropic.model_request` child for each of the compaction's model requests. Both the model and the token usage of the compaction are recorded on those children.

**3. For outcome evaluation, read the span itself.** In Managed Agents sessions, `anthropic.session.outcome_evaluation` has the four `gen_ai.usage.*` attributes directly. To break that usage down, group by `anthropic.session.outcome.id`, which is the ID of the outcome being evaluated, and by the `int` attribute `anthropic.session.outcome_evaluation.iteration`. The grader's plain-text explanation of the result is in `anthropic.session.outcome_evaluation.explanation`, a Content attribute.

| Span | Where its usage is |
| --- | --- |
| `anthropic.messages.tool_runner` | `anthropic.messages.create` children |
| `anthropic.compaction` | `anthropic.model_request` children |
| `anthropic.session.outcome_evaluation` | The span itself |